# Review Comments on a Claude Tag Rollout Plan

An operations team on the Enterprise plan drafted this plan for bringing Claude into Slack with Claude Tag. The reviewer's comments follow each line.

> 1. The on-call engineer will do the setup.

Confirm that this person is an Owner in the Claude organization. Setup takes place at `claude.ai/admin-settings/claude-tag`, and only an Owner can carry it out.

> 2. Reserve an hour for each teammate to set up Claude individually.

Remove this item. Claude Tag is set up a single time. After the Owner launches, everyone in a channel Claude is in can start right away, with no per-user setup.

> 3. Fund the usage balance, which covers cost control.

Funding is only half of it. The usage balance is the amount an Owner puts up to pay for usage-billed Slack work. The control is the spend limit, which caps how much of that balance Claude Tag can use each billing period. Add the limit to the plan as its own line.

> 4. On the first day, Claude investigates alerts in `#ops-alerts`.

The goal fits the product: Claude Tag can investigate alerts as they come in and run dashboard checks on a schedule. It needs a monitoring connection for this, like Datadog, Sentry, or PagerDuty. Put the connection step ahead of this one.

> 5. Ask people to work in channels and not to DM Claude.

A request isn't the only tool available. An Owner can disable direct messages for the entire organization. The setting reaches beyond this team, so check with other groups before using it.